**Q: I've got an MCP server behind a URL, and my colleague says the SSE and HTTP configs in the TypeScript Agent SDK have totally different fields. True?**

They match except for the value of `type`. `McpSSEServerConfig` requires `type: "sse"`, `McpHttpServerConfig` requires `type: "http"`, and both require a `url` string. The optional fields are shared as well: `headers` (a `Record<string, string>`), `timeout` (a number) and `alwaysLoad` (a boolean). Here is the HTTP shape:

```typescript
type McpHttpServerConfig = {
  type: "http";
  url: string;
  headers?: Record<string, string>;
  timeout?: number;
  alwaysLoad?: boolean;
};
```

Swap `"http"` for `"sse"` and you have `McpSSEServerConfig`. A `url` alone is not a complete config for either one, so always include `type`.